Priya maintains a support-tooling agent built on the Claude Agent SDK. It keeps following an instruction she never wrote in her prompt, so she prints every message that her `query()` loop yields and searches them. Nothing turns up.

The instruction may have come from a system reminder, which is text that Claude Code adds to the conversation on its own, such as CLAUDE.md contents, hook output or the skill list. The SDK message stream leaves system reminders out, so the messages Priya's code receives are not a full picture of Claude's input.

She has to look at the outgoing requests instead, and there are two ways to capture them. Raw request logging, turned on with `OTEL_LOG_RAW_API_BODIES` set to `file:<dir>`, saves the request bodies to a directory. A gateway she controls, reached through `ANTHROPIC_BASE_URL`, can log the bodies as they pass through.